An edtech company keeps Claude's per-channel instructions in a repository, and an intern copies changes into claude.ai by hand. A script can replace that work with the Claude Tag API, which manages Claude's settings in Slack (beta, Claude Enterprise organizations only).

1. Key the configuration by Slack's own IDs and find each channel by them. Set up any channel that's missing.
2. Compare each returned channel's stored values with the configuration.
3. Send the settings that differ, and clear those the configuration doesn't declare by setting them to `null`.

The lookup in Python:

```python
client = anthropic.Anthropic()

page = client.beta.organization.claude_tag.slack_channels.list(
    slack_workspace_id="T01ABCD2EFG",
    slack_channel_id="C05HJKL6MNP",
)

for channel in page.data:
    print(channel.id)
```

Updates use the returned `slch_` ID. Clearing must be explicit, since an omitted setting keeps its value. Step 3 has two exceptions: reply mode, which can't be cleared, and an environment refused with `runner_pool_restricted`.